For a business-school course, a teaching platform generates a reference valuation spreadsheet that must meet the professor's marking guide. The developer needs to start the job, confirm that it was received, and store an identifier that ties later review results to it.

In Claude Managed Agents (beta, header `managed-agents-2026-04-01`), one event covers this. Sending `user.define_outcome` to a session initiates an outcome: the agent works toward the description while a grader scores the result against the rubric, here an uploaded file.

```json
{
  "type": "user.define_outcome",
  "description": "Build a DCF model for Costco in .xlsx",
  "rubric": { "type": "file", "file_id": "file_01..." },
  "max_iterations": 5
}
```

The event is echoed back on receipt with a `processed_at` timestamp and an `outcome_id` (Java: `outcomeId`; PHP: `outcomeID`; C# and Go: `OutcomeID`). The echo is the confirmation, and `outcome_id` is the value to store, since the evaluation events carry it too.